# Lab exercise: back up a workspace before archiving a session (Docker Compose)

**Goal.** Practice preserving a session's `/workspace` files on a self-hosted Claude Managed Agents server that runs on Docker Compose.

**Background.** Two separate threats apply to a volume. The first is the idle limit, which is 7 days unless `CMA_SANDBOX_WORKSPACE_KEEP` in `.env` sets another value. The second is the session's own state: a terminated, archived, or deleted session can lose its volume at any time, and pausing its agent offers no protection. Archiving also can't be undone, so the copy comes first.

**Tasks**

1. Open `.env` and note the idle limit that applies to your stack.
2. Choose a test session and mount its volume, `<project>-ws-<session-id>`, read-only.
3. Make the copy with `tar` or another tool that doesn't follow symbolic links.
4. Read the output of the copy. It must contain no error.
5. Run `tar -tf` on the archive, and tick off each file that you expected.
6. Make an empty folder, and unpack the archive into it.
7. Archive the session only after steps 4 and 5 have both passed.

**Review questions**

*The copy printed no error. May you skip step 5?* No. The absence of errors and the listing from `tar -tf` are two separate checks, and both are needed.

*The agent is paused, and the session was archived only one day ago. Is its volume safe for six more days?* No. An archived session's volume can go at any time.